During development of a custom Agent Skill for the Claude API, it is convenient for each Messages request to pick up the newest upload on its own. Setting `"version": "latest"` in the Skill's `container` entry does that. Updates to the files are published as new versions of the Skill, each receiving an auto-generated ID such as `skver_01AbCdEfGhIjKlMnOpQrStUv`. Take care in production: with `"latest"`, a version uploaded by anyone in the workspace immediately changes what your agents run.

```python
{"type": "custom", "skill_id": "skill_01AbCdEfGhIjKlMnOpQrStUv", "version": "latest"}
```